Directing resources to where they reach the most neighbors was the reason a Texas food bank chief wanted an estimated return for each fundraising and program effort. He intended to apply Claude Fable to a strategic plan that he aimed to complete by the end of the year. A GPS routing system was also being added that same year. These were plans, not finished results, as described in Anthropic's case study of Montgomery County Food Bank and its President and CEO, Scott Burns.